Before recommending a meeting-notes add-on to his colleagues, Rohan, the operations lead at a small design studio, wants to see exactly which actions the AI assistant would be given. A general description is not enough for him; he wants the list.

The Vylo listing in the Claude marketplace supplies one. Vylo records meetings and writes English notes, and its listing names eight tools, meaning the operations available to Claude through the connection:

```
get_call_summaries
get_capabilities
get_transcript
list_calls
list_commitments
list_folders
list_team
list_people
```

Three names begin with `get_`: `get_call_summaries`, `get_capabilities` and `get_transcript`. The other five begin with `list_`: `list_calls`, `list_commitments`, `list_folders`, `list_team` and `list_people`. Rohan can see that this matches the listing's statement that the Vylo connection is read-only, under which Claude can see meetings, summaries and transcripts and can change nothing.